**How to verify a Zoom webhook signature**

These steps follow the Webhooks 5-Minute Preflight Runbook in the partner-built Zoom plugin of Anthropic's knowledge-work-plugins repository.

1. Keep the raw request body, meaning the original bytes of the request. The signature is verified against these bytes.
2. Read two headers. `x-zm-signature` holds the signature to verify, and `x-zm-request-timestamp` holds the timestamp of the request.
3. Reject the request if its timestamp is stale.
4. Build the payload and compute the expected value with the runbook's formula, in which `webhook_secret` is the app's webhook secret and `raw_body` is the unmodified body:

```text
payload = "v0:" + x-zm-request-timestamp + ":" + raw_body
expected = "v0=" + HMAC_SHA256(webhook_secret, payload)
```

5. Check `x-zm-signature` against `expected`.

Step 1 carries the runbook's main warning. If `raw_body` differs from the original bytes, verification fails. Pretty-printing the body changes those bytes, and so can parsing the JSON and stringifying it again. Parsed JSON should therefore never be re-serialized to serve as signature material.

Once the code is written, the runbook's three quick probes test it. A local test payload verifies the signature path. A Zoom test event should then reach the endpoint and be logged. Finally, the logs should show no repeated non-200 responses.